**Review: a draft plan for Claude SSO with Google Workspace**

An IT administrator submitted this plan for single sign-on (SSO) on a Claude Team plan.

```
Claude role:    regular member
Google access:  Super Admin
Domain:         verify after setup
App:            custom SAML app named "Claude"
Name ID format: not chosen yet
Provisioning:   SCIM
```

**Role.** A regular member can't do this setup. Team and Enterprise plans call for an Owner or Primary Owner, and a Console organization calls for an Admin. The Google Workspace Super Admin access is correct.

**Domain.** Move verification to the start. A domain verified in the Claude organization's settings is a prerequisite.

**App.** The choice is right, but the plan should give the path: Apps → Web and mobile apps → Add app → Add custom SAML app in the Google Admin console. Add a line for downloading the IdP (identity provider) metadata XML, which gets uploaded when prompted in the WorkOS setup flow in Claude's organization settings.

**Name ID.** Set the format to EMAIL and the Name ID to Basic Information > Primary email. The same service provider step takes the ACS URL and Entity ID from the WorkOS flow.

**Provisioning.** SCIM, the automatic provisioning of users from Google's directory, is limited to Enterprise plans and eligible Console organizations. Remove it here; JIT (just-in-time) provisioning is the option for a Team plan. On an Enterprise plan the line could stay, and the admin would open the app's Autoprovisioning section, click "Configure autoprovisioning," enter the Endpoint URL and Access token from the WorkOS flow, map `primaryEmail` to the Claude email field, enable provisioning and save. Autoprovisioning may have to be enabled in Google Workspace admin settings first.